The smallest agent definition that Claude Managed Agents allows has no system prompt, no tools, no MCP server connections and no skills. It also skips the description, the metadata and the multiagent delegation settings, since every one of those is optional. What cannot be dropped is a human-readable name and a Claude model, which `agents.create()` takes as `name` and `model`. The optional fields are spelled `system`, `tools`, `mcp_servers`, `skills`, `description`, `metadata` and `multiagent`.